**MCP notifications and changing tool sets**

Notifications in the Model Context Protocol (MCP) let a server tell a client that something has changed without being polled for it. They matter in dynamic environments, where the tools that an MCP server offers are not fixed. Tools may come and go for three kinds of reasons: the server's own state, its external dependencies, or the user's permissions. In protocol version 2026-07-28, a server reports such a change with `notifications/tools/list_changed`. Only clients that requested `"toolsListChanged": true` in a `subscriptions/listen` filter receive it, and only servers that declared `"listChanged": true` in their tools capability offer it.